**What does a latency change have to do to count as "kept"?**

It has to do its job on your workload. In an eval-based latency search on the Claude API, each change is measured alone against the current setup and given a status with a one-line reason. "Kept" normally means a shorter wait on the metric you chose. A change that is a limit is judged differently: quality must hold, and you record how many tasks the limit ended and what the new worst case is. For every kept change, also note whether it costs quality or money. One that does is called a trade, and trades are tried one at a time when changes are later combined.